**Protected Resource Metadata in MCP**

OAuth 2.0 Protected Resource Metadata (RFC 9728) is the means by which a Model Context Protocol (MCP) server advertises its associated authorization servers, the components that issue access tokens for it. Under the MCP authorization specification, version 2026-07-28, MCP servers MUST implement it, and MCP clients MUST use it for authorization server discovery. These duties belong to MCP authorization, which is itself optional and defined for HTTP-based transports.